`/claude-api latency-optimize` handles a project with no eval by lowering the status of its findings. An eval is the project's check on answer quality, and this claude-api skill workflow needs one before calling any Claude API latency change a win. In its absence, every change stays a proposal, and any timings reported carry the label "quality not checked". The label shows that the wait was measured while the answers were not evaluated.